The computer-use-best-practices quickstart in anthropics/claude-quickstarts includes `bash` and `python` tools that are sandboxed through `sandbox-exec`, with the profile stored in `sandbox/`. It also records trajectories, the saved records of agent runs, to `runs/…` and supplies a Streamlit viewer for them. A FastAPI debug panel lets a developer exercise the tools by hand.